A team with a coding agent on the Claude Messages API wants its slow `run_tests` tool to report back later. The developer has been looking for a flag in the tool's definition that marks it as slow.

No such change is needed. With async tools, nothing in the definition changes, and a call becomes async through the way the application answers it. The first answer is a `tool_result` block whose `status` is `"running"`:

```json
{ "type": "tool_result", "tool_use_id": "toolu_01", "content": "Started job 12. The tests are still running.", "status": "running" }
```

Later, the application sends another `tool_result` block for the same call, with the same `tool_use_id`:

```json
{ "type": "tool_result", "tool_use_id": "toolu_01", "content": "227 passed, 1 failed: test_login" }
```

The wait tool must also be declared in the request's `tools`.